Start from a list of the commands your agents run, and note which network access each one requires. None at all points to `closed`, which is also the default. A known set of hosts points to `gateway`. The entire internet points to `publicInternet`, acceptable only if the agents touch neither sensitive data nor untrusted content. Wider access than necessary is a risk: an agent hit by prompt injection can be made to send data wherever its sandbox can connect. In self-hosted Claude Managed Agents on Kubernetes, you record the decision as `egress.mode` in `cma-values.yaml`.